**Tiny placeholder files where the textures should be**

Devon is a technical artist whose repository stores large textures with Git LFS. After running `claude --worktree`, he finds placeholders in the new directory instead of the real images. A teammate on the same project has no such problem.

The difference is how each person installed LFS. Devon ran `git lfs install --local`, and the `--local` flag writes the LFS filter into the repository's own `.git/config`. In that setup, a worktree (an isolated working directory) that Claude Code creates contains LFS pointer files rather than the actual files, because Claude Code skips the repository's own filter drivers during creation. His teammate ran a plain `git lfs install`, which writes to the global git config and isn't affected.

Devon gets the real files by running this inside the worktree:

```bash
git lfs pull
```